The value-creation-plan skill in Anthropic's anthropics/financial-services repository includes an EBITDA bridge template, a table that walks from current to target EBITDA (earnings before interest, taxes, depreciation and amortization). Its columns run from Year 1 to Year 5. The first row is Base EBITDA. Six lever rows follow: organic revenue growth, pricing, add-on M&A, COGS savings, OpEx optimization and technology investment. The table closes with two rows, Pro Forma EBITDA and Margin.